**`--add-dir` as a source of `enabledPlugins`**

When you pass a directory to Claude Code with `--add-dir`, its `.claude/settings.json` or `.claude/settings.local.json` can hold `enabledPlugins` entries, which say which plugins should be on.

```bash
claude --add-dir ./shared
```

Those entries reach the current session only. Every other source (`user`, `project`, `local`, `flag`, `managed`) overrides them, and Claude Code can skip them until you save trust for the directory.